Writing the internal README for a trivia-night question generator, a developer reaches the heading "Status and housekeeping." The agent runs in sandboxes on the company's own server and keeps a list of questions already used. He assumes that old session records clear themselves once a run ends.

The feature is memory stores in self-hosted sandboxes for Claude Managed Agents, and his README needs three entries.

**Status:** the feature is in beta on the Claude API, and its beta header is `managed-agents-2026-04-01`.

**Retention:** it is not eligible for zero data retention (ZDR). The one exception is self-hosted Managed Agents under Legacy ZDR.

**Cleanup:** his assumption is wrong. Sessions are stateful resources, and their transcripts persist until he deletes them, so removing old ones is a task for his team to schedule.